Before every quarterly meeting, a self-employed bookkeeper has to produce a summary report, a spreadsheet of expenses and a slide deck for her client. She usually feeds Claude one small request at a time and sits watching, because she assumes it stops the moment she turns to other work.

On the Claude Max plan, she can hand Claude longer, multi-step tasks such as reports, spreadsheets and presentations, and Claude keeps going on them in the background. She can describe the whole job, for example a report plus its supporting spreadsheet, and move on to other clients while Claude works. Max is a paid plan for individual consumers, and it has usage limits: a five-hour limit, a weekly limit across all models, and a separate weekly limit for Fable.